# Review of a setup plan: Amplitude for Claude Tag

A colleague submitted this plan for connecting Amplitude to Claude Tag with the **Sign in to Amplitude as Claude** route, which lets Claude use Amplitude's MCP tools as a signed-in user.

```text
1. Create a dedicated Amplitude user and give it the Admin role.
2. Add that user to every Amplitude project.
3. Add Amplitude from the Claude's connectors tab and sign in.
4. Afterwards, decide which channels should have the connector.
5. Use the same Amplitude entry for the User Profile API.
```

**Line 1.** The dedicated user is right, and the role is too broad. Amplitude's MCP tools can create and edit charts, dashboards, and cohorts, so they do more than read. Pick the most limited role that covers the channels' needs in each project, such as Viewer.

**Line 2.** This gives up one benefit of the dedicated user, which is that Claude reaches only the projects the user is added to. Add the projects the channels need. The other benefit remains: Claude's activity in Amplitude traces back to one account.

**Lines 3 and 4.** Swap the order. This would be the organization's first Amplitude credential added from the **Claude's connectors** tab, and such a credential is on in every workspace and channel as soon as it's saved. Finishing the sign-in saves it, so narrower reach has to be worked out before anyone signs in.

**Line 5.** The **Amplitude** entry doesn't cover the User Profile API. That API sits on another host, `profile-api.amplitude.com`, and uses a different authentication header. Connect it separately as a custom service.